**Q: I told my analyzer subagent "improve the score" on our Claude app's eval and it proposed edits to files it shouldn't touch. How should I frame the goal?**

In eval hill-climbing, the analyzer reads train-split results and proposes the round's change. Its brief names four constraints: the target metric with its direction, the guardrail metrics that must hold, the off-limits list, and the approximate noise floor (run-to-run variation) on the target. As a template:

```
This round's target is <metric> (<higher|lower> is better);
<guardrail metrics> must not regress.
The off-limits list is: <...>.
The noise floor on <metric> is about <±X>.
```

Direction matters because the goal may be cost or latency down while quality holds. The floor lets the analyzer decline when even a full fix would land inside it.